**Worked example: one task across desktop, cloud and phone**

Priya is an analyst whose Claude Enterprise organization has turned on Chat and Cowork unified, the admin setting for the new unified Claude experience.

**At her desk.** She opens the Claude desktop app and asks how to summarize quarterly sales figures. No choice between chat and Cowork appears, because every conversation starts as a chat.

**Reaching her files.** The spreadsheets sit in a folder on her laptop. Local access is optional in the unified experience. Members can link their computers through the desktop app so that Claude can work with local folders, local MCP servers, and applications. The organization's Computer access and device policies govern this. Hers permit it, so she links the laptop.

**The task grows.** Priya asks Claude to compute the totals and build a report. Since this means running code and working with files, Claude continues the same conversation in a Cowork cloud session, an isolated sandbox managed by Anthropic. Nobody asks her to switch modes. Her conversation gets its own virtual machine for the longer work.

**On the train.** She opens Claude on her phone and picks up the task that she started on desktop, where Claude has returned the finished report for review. The web would have served equally well.

**Afterward.** A few idle minutes later, the virtual machine is stopped and its disk is saved as an encrypted snapshot. The sandbox environment expires 30 days after its creation.

An organization that uses zero data retention (ZDR), the HIPAA-ready configuration, or customer-managed encryption keys (CMEK) couldn't follow this example, as the experience isn't available to it yet.